Anthropic's Viaweb test, reported in December 2023, checked Claude 2.1 on a sentence that was not out of place. The order of Paul Graham's essays was randomized within the 200K context, and the model was asked "What did the author do a few hours before the Yahoo acquisition was announced?" The answer lies in a line at the start of Graham's Viaweb essay: "A few hours before the Yahoo acquisition was announced in June 1998 I took a snapshot of Viaweb's site." Claude 2.1 answered correctly wherever that line sat, with the original experiment's prompt format unchanged.